**One transcript, one writing process**

Two Claude Code processes writing to a single transcript is the outcome that Claude Code avoids when you reopen a stopped session. If some other live Claude Code process on this machine already has the saved conversation open, no second process is started, and you get a refusal such as `Can't open — this session is running in another terminal`. You meet this check when you open the stopped session's row in agent view.